Mei has an empty folder and an idea for an agent that answers customers' questions. She knows what she wants to call it, while her colleague Dan, starting a different project, has not picked a name yet.

Both can begin with `/new-sdk-app`, the interactive command of the Agent SDK Development Plugin, which guides the user through creating a new Claude Agent SDK application. The project name is optional on the command line. With a name, the form is:

```bash
/new-sdk-app my-project-name
```

Mei would put her own name there, as in `/new-sdk-app customer-support-agent`. Dan can run the command alone:

```bash
/new-sdk-app
```

In that case the project name is among the things the command asks for. Either way it proceeds through clarifying questions about the project, such as language, agent type and starting point.